Marco, a video editor with little coding background, tried following a friend's notes to hook a local tool into Claude Desktop. The notes had him hand-editing a JSON file and installing dependencies, and he gave up halfway.

Desktop extensions remove that work. A desktop extension is a single-click installable package, distributed as a .mcpb file, that installs and manages a local MCP server in Claude Desktop. MCP, the Model Context Protocol, is the open protocol that links LLM applications to outside data sources and tools. With an extension, Marco does not configure JSON files manually or manage dependencies himself. Installing a local MCP server becomes about as easy as adding an extension to a web browser, and he manages it afterwards from Settings > Extensions.